**How do I tell whether the migration skipped any folders?**

*After moving Claude Desktop to Claude Enterprise, the status file on a few machines shows an empty `gaps`. Can I take that to mean all folders came across?*

Only if that migration ran on Claude Desktop 7.37095.0 or later. On those releases, leaving folders out makes `gaps` in the migration's status file list `sessions`, `projects`, or both. Claude also logs a warning to `main.log` containing `left one or more folders unconnected`. That warning gives a count of the folders, not their names.

Migrations that ran on earlier releases wrote neither those `gaps` entries nor the warning. For those computers, an empty `gaps` proves nothing about whether every folder arrived.